**"Bot JID not found" in Zoom Marketplace**

"Bot JID not found" indicates that the Chatbot feature is not enabled for a Zoom app, according to the Team Chat troubleshooting guide of the Zoom plugin for Claude in Anthropic's knowledge-work-plugins repository. The Bot JID is the bot's identifier, sent as `robot_jid` in chatbot messages. To obtain it, the developer goes to Zoom Marketplace → Your App → Features and toggles **Chatbot** ON. The Bot JID then appears under **Bot Credentials**.